The analytics dashboard at an online music school can't reach a bulk job that the content team ran yesterday to write lesson summaries with Claude. The job's ID is correct. The dashboard simply makes its API requests in a different Claude Platform Workspace.

This is how the Message Batches API is designed. A Message Batch and its results are isolated within the Workspace where the batch was created. Two kinds of access exist: API requests made in that same Workspace, and users who have permission to view Workspace batches in the Console. To read the summaries, the dashboard sends its requests in the content team's Workspace, or a user with that permission opens the batch in the Console.

Separation also holds inside a batch. Each request is processed independently, with no data leakage between requests, so one lesson's request shares nothing with another's.